**One technology is swamping my integration, and it's by far my biggest dataset. I figure I should subsample it. Does the scvi-tools skill agree? I also have few genes in common.**

It agrees. The troubleshooting table in the skill's sysVI batch-correction reference (bio-research plugin, anthropics/knowledge-work-plugins) attributes one system dominating the integration to unbalanced dataset sizes, and its solution is to subsample the larger dataset. A system here is a technology or study whose data you are combining. Your second problem has its own entry in the table: having few common genes is attributed to the data coming from different platforms, and the listed solution is gene name mapping.